**Q: Does the Amplitude connector for Claude have tools named for dashboards, experiments or notebooks? I can't work out what they would be called.**

Look among the tools whose names begin with `use_`. The Amplitude connector's listing in the Claude marketplace names seven of them:

- `use_amp_ai_visibility`
- `use_amp_dashboards`
- `use_amp_experiments`
- `use_amp_flags`
- `use_amp_notebooks`
- `use_amp_skill`
- `use_amplitude_ai_feedback`

The three that match your question are `use_amp_dashboards`, `use_amp_experiments` and `use_amp_notebooks`. Six of the seven start with `use_amp_`; the exception is `use_amplitude_ai_feedback`, which spells out the product name. Two names contain `ai`: `use_amp_ai_visibility` and `use_amplitude_ai_feedback`. These seven form the second-largest group among the connector's 24 tools, after the nine "get" tools.